Hand-assembled JSON strings are how a Rust-based aquarium controller currently talks to Claude for its daily water-quality summary, and a misspelled field has already cost its author an evening.

The beta Rust SDK for the Claude API replaces those strings with a builder. This program sends one message to Claude Opus 5.6:

```rust
use anthropic::{
    Client,
    types::messages::{MessageCreateParams, MessageParam, Model},
};

#[tokio::main]
async fn main() -> anthropic::Result<()> {
    let client = Client::from_env()?;
    let params = MessageCreateParams::builder()
        .model(Model::ClaudeOpus5_6)
        .max_tokens(1024)
        .messages([MessageParam::user("Hello, Claude")])
        .build();
    let message = client.messages().create(params).await?;
    println!("{}", message.text());
    Ok(())
}
```

`Client::from_env()?` creates the client. The builder takes the model, the token limit and the messages, and `.build()` finishes it. `client.messages().create(params).await?` sends the request, and `message.text()` reads the reply's text. `MessageCreateParams`, `MessageParam` and `Model` are imported from `anthropic::types::messages`. He swaps the greeting for his sensor readings.